An HR coordinator remembers that several Confluence pages have titles starting with "onboard", though the endings differ. He wants the most recently edited ones at the top. Confluence Query Language (CQL) handles both needs, and the confluence plugin's API reference in Anthropic's claude-tag-plugins repository gives this exact query:

```
type = page AND title ~ "onboard*" ORDER BY lastmodified DESC
```

The `~` operator means contains or fuzzy match, which suits a title he only partly recalls. The complete set of operators is `=`, `!=`, `~`, `!~`, `>`, `>=`, `<`, `<=`, `IN` and `NOT IN`. Conditions are combined with `AND`, `OR`, `NOT` and parentheses.

Sorting uses `ORDER BY <field> [ASC|DESC]`; here `lastmodified DESC` puts the latest edits first. He passes the query as the required `cql` parameter of Confluence's v1 `GET /rest/api/content/search`.